Nadia is planning a Claude Desktop rollout at an engineering consultancy that uses Microsoft Entra ID. During a pilot, staff signed in to the LLM gateway through a browser tab, and she asks whether the operating system could handle the sign-in instead.

It can. The standard gateway single sign-on setup sends users through their browser, but the Claude Desktop key `inferenceGatewayOidcAuthFlow` can run the sign-in through the OS identity broker. Single sign-on itself still needs `inferenceCredentialKind` set to `interactive` together with `inferenceGatewayOidc`.

The decision should come early, because Nadia needs to read the broker guide before she registers the application with her identity provider. One exception matters for some organizations: Microsoft Entra tenants in GCC High or DoD sign in through the system browser, not the OS identity broker.